**Tracing an error card after a client rollout**

The morning after a policy change, Lena's help desk gets screenshots from Windows users: Claude Desktop won't open SSH remote sessions and shows "Ask your IT team to fix the configured SSH program".

The card appears when `sshTransport` is `system-openssh` and the OpenSSH client named in `sshClientPath`, here Git for Windows' `ssh.exe`, misses one of Claude Desktop's conditions. Those conditions cover the client's folder, its version (OpenSSH 8.5 or later) and where both settings come from.

Lena narrows it down in two steps:

1. She selects **View details** on the card and reads the `Claude needs:` line.
2. If that line is missing or names only Microsoft's OpenSSH, she reads `ssh.log` in Claude Desktop's logs directory.